**We're reorganizing our Workspaces. Can I move an MCP tunnel to a different one? Also, one tunnel shows `workspace_id: null`. Is it orphaned?**

No on both counts. A tunnel never moves to another Workspace; it stays in the one it belongs to.

As for the `null`: in the `BetaOrganizationTunnel` object from the beta Claude Admin API (returned, for example, by the deprecated Archive Tunnel endpoint), `workspace_id` holds the ID of the tunnel's Workspace, such as `wrkspc_01AbCdEfGhJkLmNpQrStUvWx`. The field may be `null` for a tunnel in the default Workspace. Code that groups tunnels by Workspace should accept either a string or `null` here.